# Path Reference: Who Creates What for Self-Hosted Memory

Four paths matter when a self-hosted worker for Claude Managed Agents (beta) mounts memory stores. Each has a different creator, and mixing them up causes failed work items.

| Path | Created by | Applies to |
|---|---|---|
| `/mnt/memory` | You | Every host or sandbox image |
| `/mnt/memory/user-preferences` (example) | The worker | Each attached store |
| `/System/Volumes/Data/mnt/memory` | You | macOS |
| `/mnt` as a symbolic link | macOS, from `/etc/synthetic.conf` | macOS |

**The parent.** With one sandbox per session, the image must offer a writable `/mnt/memory`. No bind mount to the host is needed, because the store keeps the lasting copy of every memory.

**The store directory.** This is the `mount_path` (`mountPath` in Java and PHP; `MountPath` in C# and Go). It appears when the worker claims a session and is removed when the worker finishes with it. Leave it alone: existing content, or even an empty directory, fails the work item.

**The data-volume directory.** The macOS root volume is read-only, so an administrator creates the backing directory elsewhere, naming the worker's user if it isn't `$USER`:

```bash
sudo mkdir -p /System/Volumes/Data/mnt/memory && sudo chown "$USER" /System/Volumes/Data/mnt/memory
```

Other locations are possible with a matching `synthetic.conf` line, but Anthropic has tested only this one, on macOS 26.7.1 with the `ant` CLI worker.

**The link.** Once `synthetic.conf` holds the `mnt` line, this creates the link with no restart:

```bash
sudo /System/Library/Filesystems/apfs.fs/Contents/Resources/apfs.util -t
```

`ls -ld /mnt /mnt/memory` should then show `/mnt -> System/Volumes/Data/mnt` and the worker's user owning `/mnt/memory`.